The repository and the triggering PR or issue mark the edge of what Claude can reach during a GitHub run. Executing commands beyond that context is documented as something it cannot do, since its access covers nothing else. This scope limit is part of Claude Code Action, Anthropic's general-purpose Claude Code action for GitHub pull requests and issues.